**The host for the Claude for Government Compliance API**

The Claude for Government service hostname serves the Compliance API, and `api.anthropic.com` does not. It is the same host you use to reach the admin portal, and your Anthropic representative can confirm it if you are unsure. Where your network enforces a tenant restriction, Compliance API requests are subject to that restriction too.

```http
GET https://<claude-for-government-host>/gateway-api/v1/compliance/activities?since=<start-time>&limit=500
x-api-key: <your-compliance-api-key>
```